`always_ask`, the default permission policy of the MCP toolset in Claude Managed Agents (beta), does not follow a Model Context Protocol (MCP) tool that you wrap as a custom tool. The wrapped tool is a `custom` entry on the agent, and custom tools default to `always_allow`. Add a `permission_policy` to each wrapped tool's declaration to set the policy yourself. The field is spelled `permissionPolicy` in the Java and PHP SDKs and `PermissionPolicy` in the C# and Go SDKs.